**Setting visibility for Lovable projects and folders**

Visibility in Lovable's Claude connector is set through a separate tool for each of two objects. For a folder, the tool is `set_folder_visibility`; for a project, it is `set_project_visibility`. The pair is part of the 24-tool list published in the Claude marketplace for the Lovable MCP Server, a connector that lets users create, iterate on, inspect, and deploy Lovable projects.